**`listTools()`, `callTool()` and `closeGracefully()` on a Java `McpClient`**

`listTools()`, `callTool()` and `closeGracefully()` are methods of a synchronous Java client for the Model Context Protocol (MCP), built with `McpClient.sync(...)` and used after `mcpClient.initialize()`. `listTools()` returns a `ListToolsResult`. `callTool()` takes a `CallToolRequest` holding a tool name and an argument map, and returns a `CallToolResult`. `closeGracefully()` shuts the client down. Against the Spring AI weather server (protocol version 2025-11-25), the sequence is:

```java
mcpClient.initialize();

ListToolsResult toolsList = mcpClient.listTools();

CallToolResult alert = mcpClient.callTool(
  new CallToolRequest("getAlerts", Map.of("state", "NY")));

mcpClient.closeGracefully();
```